# Decision guide: does a project-enabled Claude Code plugin need an install?

A plugin set to `true` under `enabledPlugins` in a project's `.claude/settings.json`, and nowhere else, follows a default rule in Claude Code: no load at session start until it is installed on your machine. The `/plugin` **Errors** tab reports this with a line ending in `isn't installed here`, provided that the marketplace was on the machine when the session began. A few cases skip the install, depending on where the plugin comes from.

| Where the plugin is | What you do |
| :- | :- |
| In a seed directory | Nothing |
| Listed by a relative path in a marketplace you added from a local path | Nothing; it loads at session start |
| Listed by a relative path, such as `./plugins/formatter`, in the `marketplace.json` of a git marketplace you've added | Run `/reload-plugins` to load it for the current session only, or set `CLAUDE_CODE_SYNC_PLUGIN_INSTALL=1` to load it for one non-interactive `-p` run |

**When none of the rows fit, or the git-marketplace options are too short-lived,** install the plugin. From a shell in the project, pass its `enabledPlugins` key:

```shell
claude plugin install <name>@<marketplace> --scope project
```

Follow with `/reload-plugins` or a new session. Choose `--scope project` if you are willing to repeat the command in each clone, and `--scope user` if one install should serve all your projects.

**For a plugin with an external source,** Claude Code fetches it only if the `true` comes from your user settings, a `.claude/settings.local.json` that git doesn't track, the `--settings` flag, or managed settings. The project's shared `.claude/settings.json` isn't on that list.